A piano teacher once missed a lesson because he typed it into his calendar on the wrong date. He can't ask anyone to look for such slips, since he doesn't know they are there. He wonders whether an assistant has ever caught one unprompted.

Anthropic reported such a case from early testing of Claude Duet, its app where Claude works as a proactive agent. The company gave small business owners and entrepreneurs early access, and some used it to help run their businesses. One tester, Jess, gets a rundown from Claude Duet each morning. One day, without being asked, it flagged a property showing that was on her calendar for the wrong day. "[This is] exactly the kind of thing I want caught without having to ask," she said. This is one tester's experience, as Anthropic relayed it.